**A Linux dev box behind a proxy, used from Claude Desktop**

Some remote Linux machines need a proxy or a CA certificate. To run Claude Code on such a machine from Claude Desktop, configure the proxy or the certificate for SSH sessions. More generally, any remote machine you connect Desktop to over SSH must have the network access that Claude Code requires. This is the network item among the remote machine requirements for SSH sessions.